**My Agent Skill runs a really long multistep process and I can't tell where Claude is in it. Is there a way to see progress?**

Include a checklist in the Skill's instructions. For particularly complex workflows, Claude can copy the checklist into its response and check off each item as it advances. Both of you benefit, since the list helps Claude track its place and shows you how far the work has come. A PDF form filling Skill could supply this:

````markdown
Copy this checklist and check off items as you complete them:

```
Task Progress:
- [ ] Step 1: Analyze the form (run analyze_form.py)
- [ ] Step 2: Create field mapping (edit fields.json)
- [ ] Step 3: Validate mapping (run validate_fields.py)
- [ ] Step 4: Fill the form (run fill_form.py)
- [ ] Step 5: Verify output (run verify_output.py)
```
````